**Decision guide: Claude Sheets, Claude for Excel, or Claude for Google Workspace**

The main question is where the file has to live. Claude Sheets, in beta on Pro, Max, Ultra, Team, and Enterprise plans, puts a spreadsheet inside Claude. Claude for Excel and Claude for Google Workspace work the other way around and bring Claude to files you already keep in those apps.

**The file must stay in Excel or Google Sheets.** Use Claude for Excel or Claude for Google Workspace in that app.

**You and your team will build and update the file with Claude.** Claude Sheets fits trackers, budgets, plans, and models of this kind. People and Claude edit the same cells simultaneously, and the sheet is saved as an artifact in the Artifacts tab. The beta handles common spreadsheet work, with room for over 500,000 filled cells per sheet.

**The data starts elsewhere but can move.** Claude Sheets imports CSV files, imports from Google Sheets and from Excel, and accepts pasted data from Excel or Google Sheets. A sheet can later be downloaded as .xlsx or CSV, and "Send to" continues the work in another tool.

**Other people need access.** A new sheet is private to its creator until they open it and click "Share." Anyone given "Can edit" access works alongside you and Claude. People from outside your organization lose some options and cannot add comments. The "Anyone with the link" setting opens the sheet only for people signed in to Claude, and they can view it but not change it.